A consulting firm keeps a searchable archive of its staff's cloud sessions and wants to refresh only those that changed since the last run. The developer's workaround is to download everything each hour and compare copies.

The Claude Compliance API can poll for sessions with new activity: call `GET /v1/compliance/apps/sessions/remote` with `order_by=updated_at`. This order needs a lower bound, either `updated_at.gte` or `updated_at.gt`, and the only other filter it allows is `organization_ids[]`. Omitting the bound, or adding a filter such as `user_ids[]` or `project_ids[]`, returns a 400 `invalid_request_error`:

```text
order_by=updated_at requires updated_at.gte or updated_at.gt, and allows no other filter except organization_ids[].
```

The developer can set `updated_at.gte` to the time of the previous run, written in RFC 3339 format with an explicit UTC offset. On the first page, that bound must fall within the last 30 days.